Deepak's company runs Claude through Amazon Bedrock. In the Code tab of Claude Desktop he has Sonnet 4.6 selected and wants Claude to work without routine permission prompts, yet the **Auto** entry in the mode selector is grayed out and reads `Not available for the selected model`.

Sonnet 4.6 is a supported model. On third-party providers such as Amazon Bedrock, Microsoft Foundry and Google Cloud's Agent Platform (formerly Vertex AI), auto mode supports the same models as on the Anthropic API: Claude Opus 4.6 or later, Sonnet 4.6 or later, Haiku 5.5, or a Fable model. These providers add one condition, though. Opus 4.6 and Sonnet 4.6 need Claude Desktop v6.28899.2 or later.

When that message appears with either model selected, Deepak should check which Desktop version he has and update the app.